**I work on the provider side, and a colleague works for a payer. Do we each need a different Anthropic healthcare plugin?**

No, one plugin covers both of you. Claude for Healthcare, in Anthropic's GitHub repository anthropics/healthcare, is a single plugin that bundles skills for payer, provider, pharma, research and general engineering work. A skill is a procedure Claude reads, with steps, templates and domain reasoning. The skills load only when they are relevant, which keeps the bundle cheap. You install it once and use whichever skills apply to your role, and your colleague does the same. The plugin is marked experimental and is provided for evaluation against test or sandbox systems.